**Q: My teammates can't find our group when they try to share a project. I thought groups were visible to everybody?**

Not by default. In Claude Enterprise, groups appear only on admin surfaces until an admin changes the Visibility settings when creating or editing the group. There are three. "Discover this group" lets members look the group up by name, without revealing its members, spend limits, or role assignments. "Share resources with this group" lets members share things like projects, skills, and plugins with it. "See group members" shows members who is in the group, listed by name and email address. For your teammates, look at the discover and share settings.